A marketing administrator has to pick a shared monthly Claude amount for her team and is about to guess a round number.

For a pooled group budget (beta, Claude Enterprise plans), which is one monthly amount a group shares, the first figures should come from last month's actual spend, not an estimate. A good starting point is a pooled budget of about three times last month's group spend, and a member monthly limit of about three times the top spender's spend. If her team spent $1,000 and its top spender used $200, that means about $3,000 and about $600.

Editing limits for the group in Organization settings > Usage suggests the numbers automatically. To verify them, she opens Analytics, filters the members table to the group, and adds up the spend. Sorting that table by spend puts the top spender in the first row.